**We pin the Claude Code version for our team. What's the oldest release that works with each recent model?**

Each of these models has its own minimum Claude Code version:

| Model | Minimum Claude Code version |
| :- | :- |
| Opus 4.7 | v2.1.111 |
| Opus 4.8 | v2.1.154 |
| Sonnet 5 | v2.1.197 |
| Opus 5 | v2.1.219 |
| Opus 5.5 | v2.1.280 |
| Sonnet 5.5 | v2.1.284 |

A version below the listed minimum sends a thinking configuration that the model no longer accepts, and the request fails with a 400 reading `"thinking.type.enabled" is not supported for this model`. Pinning at v2.1.284 or later meets the minimum for all six models. To move an older install forward, run `claude update` and restart Claude Code.